Until the result of an ordinary tool call comes back, an agent in Claude Managed Agents can neither reply to you nor make progress on anything else. For a tool that needs several minutes, the conversation stalls for that long. The fix is to have a short script, written by the agent, make the call and wait for the result while the conversation continues. That arrangement is called async tools, and it is in beta on select models.